# Two Font Settings in the Claude App

The Claude app treats typography as two separate choices. One setting, Interface font, changes the font of the app's interface. A second setting, Response font, decides whether Claude's responses appear in that same font.

## Interface font

Interface font is located in Settings > Appearance, or in Settings > General for anyone using the older Settings layout. It lists five choices: Default, Anthropic Sans, System, OpenDyslexic, and Atkinson Hyperlegible Next.

## Response font

Response font has two options. Match interface makes Claude's responses use whichever font was chosen for the interface. Anthropic Serif sets the responses in Anthropic Serif instead. Because the two settings are separate, a person can select OpenDyslexic for the interface and then decide whether the responses follow it or use Anthropic Serif.

## The refreshed look on Claude for iOS

Claude for iOS, in its refreshed look, has its own route and its own list of response fonts. Settings is reached by opening the side menu and tapping the gear, or your initials or photo. Tapping "Appearance" there leads to the appearance options.

The "Response font" entry on that screen offers "Anthropic Sans" or "Anthropic Serif." This pair differs from the Match interface and Anthropic Serif pair described above, so the choice is made between two named fonts. When Appearance is not shown in the iOS Settings, "Response font" sits directly on the main Settings list.